Two teams at a hotel-booking company want Claude's Slack settings kept as code. The platform team already describes its cloud setup in Terraform files and wants to see what will change before anything happens in Slack. The support-tools team deploys everything through a pipeline it built itself.

Claude Tag, whose API is in beta for Claude Enterprise organizations only, offers each team a different route.

For the platform team, the `anthropic_beta_claude_tag_*` resources in Anthropic's Terraform provider fit. Terraform is the right choice when your other configuration already lives in Terraform, or when you want to review a plan before Claude's settings change in Slack.

The support-tools team should skip Terraform. When you run your own pipeline, you sync settings from version control by calling the Claude Tag API instead.